Freelancer Jonas works across a dozen client repositories. He wants one personal set of standing instructions for unattended repeat runs in Claude Code, but one client's repository needs different ones, and he isn't sure which copy wins.

Claude Code reads those instructions from `loop.md`, the file that sets the default prompt for a bare `/loop` (the skill that repeats a prompt during a session). It checks two places and uses the first file it finds. The project-level `.claude/loop.md` takes precedence when both exist. The user-level `~/.claude/loop.md` applies in any project without its own.

So Jonas puts his general instructions in `~/.claude/loop.md` and adds `.claude/loop.md` only to the special client's repository. If neither file existed, `/loop` would fall back to Claude Code's built-in maintenance prompt, which continues unfinished work, tends the pull request and runs cleanup passes.